**I assumed `updated_at` moves on any edit, but I renamed a chat in claude.ai and the Compliance API shows the same timestamp. What changes it?**

Three events update the `updated_at` timestamp returned by `GET /v1/compliance/apps/chats`: the chat receives a new message, the chat is moved into or out of a project, or the chat is deleted in claude.ai. Other edits, renaming included, are not guaranteed to change it, so what you saw is within the expected behavior.

This affects incremental polling. A poll with `order_by=updated_at` returns a chat again after one of those three events, but it is not guaranteed to return the chat after a rename. Don't depend on that poll to pick up new chat names.